Housekeeping on Claude Managed Agents sessions includes seeing which sessions exist, archiving one, and deleting one. Archiving and deleting are separate operations, each aimed at a single session ID. TypeScript developers reach them through three beta methods: `client.beta.sessions.list()` for the listing, `client.beta.sessions.archive(sessionId)` for archiving and `client.beta.sessions.delete(sessionId)` for deletion.

```typescript
const sessions = await client.beta.sessions.list();

// sessionId and otherSessionId are IDs of existing sessions
await client.beta.sessions.archive(sessionId);
await client.beta.sessions.delete(otherSessionId);
```